Getting a legal hold notice to custodians is a manual step for users of the claude-for-legal litigation-legal plugin: they receive a drafted .docx and email it themselves according to house convention. Direct sending through a Gmail/O365 MCP, which would still come after user review, is described only as a future integration that could be added. Drafting without sending is one of the stated limits of the `legal-hold` skill.